**Briefing: reported results of AppFolio's Claude deployment**

**Subject.** AppFolio is a medium-sized North American software company in the real estate industry. It runs Claude in Amazon Bedrock to provide AI-assisted responses and task automation across Realm-X, its platform's embedded generative AI solution. Its customers are property managers, who together serve over eight million residents. Anthropic's case study of AppFolio says the deployment helps these customers save time on routine communication while keeping service secure and professional.

**Headline figures.** The case study reported four outcomes that AppFolio achieved with Claude:

1. Adoption rates reached 3x, which it attributed to Claude 3 Haiku's faster response times.
2. Property managers saved an average of 11 hours weekly on communications.
3. Over half a million AI-suggested responses were processed.
4. Message response time fell by an average of 26 seconds.

**How to read the time figures.** The weekly figure is self-reported: beta customers, who are property managers, said they saved about 11 hours per week, and it covers communications alone. The 26 seconds is an average per message, saved while the system ensured appropriate tone and context.

**Where the time went.** According to the case study, property managers are using the reclaimed time on higher-value activities. Teddy Ho, Principal Product Manager at AppFolio, described the spread of outcomes: "We've seen the full range of benefits. From teams getting more important tasks done to employees having better work-life balance."